A product manager types, "I need a PRD for our onboarding redesign," and wonders whether a request like that counts as the kind Claude should meet with a guided writing process. Under Anthropic's doc-coauthoring skill, a file of instructions for Claude in the anthropics/skills repository, it does.

The skill lists three trigger conditions. One is a user mentioning the writing of documentation, with phrases such as "write a doc", "draft a proposal", "create a spec" or "write up". Another is naming a specific doc type: "PRD", "design doc", "decision doc" or "RFC". The third is broader and applies when the user seems to be starting a substantial writing task. The product manager's message names a doc type, so the skill has Claude offer its structured co-authoring workflow.